**Giving the same file the same verdict (Inference hooks file checks, beta)**

Consistent answers for a repeated file come from judging each request purely on what it contains. An AI security server for Claude Enterprise's Inference hooks needs this habit because a single document can show up several times. Attaching it in a chat or project may trigger two requests with no link between them, and uploading it again triggers another. Every one of them expects a separate allow or deny verdict and carries a distinct `request_id`. These requests are file frames, and counting them doesn't give a count of files.